Local session transcripts, which the Compliance API serves for sessions on users' machines, are under Anthropic's control by default and retained for 6 years. Control moves to the organization once it sets a finite custom conversation retention period. In organizations with HIPAA readiness enabled, the period is 30 days. A custom period applies even when it is shorter than 6 years, and lengthening it later restores nothing that has expired. Export any transcript you must keep past the period before it expires.